**Q: I want my Python agent to use only the MCP servers I define in the script, with nothing picked up from user or project config. Is there an option for that?**

Yes. In the Claude Agent SDK, set `setting_sources=[]` in `ClaudeAgentOptions`. With the empty list, the agent loads no user or project settings, so the only MCP (Model Context Protocol) servers in use are the ones configured in your code:

```python
from claude_agent_sdk import ClaudeAgentOptions

options = ClaudeAgentOptions(
    model="claude-opus-5-5",
    mcp_servers=git_mcp,
    allowed_tools=["mcp__git"],
    setting_sources=[],
)
```

In this snippet `git_mcp` is your dictionary of server definitions. The Claude Cookbook's observability example pairs this option with `disallowed_tools`, which handles a separate job: keeping the agent off tools such as Bash.